**Q: Which managed settings key turns off Claude Code cloud sessions on a particular laptop?**

There isn't one. Cloud sessions have no per-device managed settings key. On Team and Enterprise plans, an Owner enables or disables cloud sessions for the whole organization in Claude Code admin settings at https://claude.ai/admin-settings/claude-code.

Remote Control is switched on or off organization-wide by an Owner on that same page, and it has one extra option: you can also disable it per device with the `disableRemoteControl` setting. That may be the key you were thinking of. In short, Remote Control has both an organization-wide control and a per-device one, while cloud sessions have the organization-wide control and no per-device managed key.